**How to prepare a comment feature with the Zoom plugin's Tasks reference**

Suppose an integration needs to read, post and delete comments on Zoom tasks. The partner-built Zoom plugin in Anthropic's knowledge-work-plugins GitHub repository has a file for this lookup, `skills/rest-api/references/tasks.md`.

1. **Find the endpoints in the reference.** The file presents itself as the authoritative inventory of Zoom Tasks endpoints and is intended for endpoint discovery. It is a mirror of the official Zoom API Hub OpenAPI document, with methods and paths generated from that document's `paths` object.

2. **Note the three operations under the Comment tag.**

```
GET    /tasks/items/{taskId}/comments
POST   /tasks/items/{taskId}/comments
DELETE /tasks/items/{taskId}/comments/{commentId}
```

   The GET call, operation ID `GetAV1TasksComment`, gets a task's comments. The POST call, `addComment`, adds a comment to the task. The DELETE call, `DeleteTaskComment`, deletes the comment identified by `{commentId}`.

3. **Look up scopes before writing code.** The reference says that scope names, the permissions an operation requires, are defined per operation and are frequently granular. It tells implementers to check the API Hub page for each operation to get the exact scopes. For this feature that means checking three pages, one each for reading, adding and deleting.

4. **Use the examples for orchestration only.** The rest-api skill's `examples/` directory is where the reference sends readers for orchestration patterns. It adds that the directory is not the canonical source of path names, so paths should come from the inventory in step 1.